**Short on purpose: reading the async example correctly**

No `thinking` parameter, no `fallbacks`, and nothing that handles a second message from the user: these absences in a Claude Messages API example are choices made for brevity. The same program never reports partial tool output, gives up when the Anthropic SDK has no retries left, and has no branches for programmatic tool calling, server tools or the MCP connector. The program is the sample Python async tool loop, which demonstrates async tools, the feature that lets Claude keep working while a slow custom tool such as `run_tests` runs.